**Cache expiry as the only way out of the Claude prompt cache**

Automatic expiry is what removes a cached prefix in Claude prompt caching. A cached prefix is the leading portion of a prompt, up to a `cache_control` breakpoint, that later requests can resume from. It expires on its own after a minimum of 5 minutes of inactivity. The Claude API gives developers no way to clear the cache manually, so an entry leaves the cache only by going unused.